A florist network's developer copies her working Python call that lists Claude's service keys, changes the method name to fetch a single one, and has to rethink the arguments. The Claude Tag API (beta, Claude Enterprise organizations only) uses two IDs for Bundle credentials. A Bundle's ID starts with `capp_`. A credential's ID starts with `apc_` and arrives in the `id` field of the create response.

In the Python SDK, `create` and `list` take the Bundle ID positionally. `retrieve` puts the credential ID in that position and takes the Bundle ID as the `bundle_id` keyword:

```python
client = anthropic.Anthropic()

credentials = client.beta.organization.claude_tag.bundles.credentials.list(
    "capp_011CZkZjLP1cWxj5EtMmdgbq"
)

credential = client.beta.organization.claude_tag.bundles.credentials.retrieve(
    "apc_01SvpyRQK3nN6eH9uhRA7n1q",
    bundle_id="capp_011CZkZjLP1cWxj5EtMmdgbq",
)
```

If the `apc_` ID wasn't saved, the list is where to find it.